Draup for Sales covers both the technology and the outsourcing of an account, meaning a company that a seller is researching. On technology, Draup's Claude marketplace listing says the plugin shows the products the account uses and dated technology adoptions. On outsourcing and deals, it shows the service providers the account works with and the workloads for which it works with them.